**Is there a way to hook my phone number up to Claude so it can get calls made for me?**

Yes. Popcorn is a plugin in the Claude marketplace, listed at claude.com/marketplace/plugins/popcorn-mcp, and its one-line description reads: "Connect your phone number to Claude and make calls." Once your number is connected, you describe a call to Claude and it is made on your behalf. The calling itself is done by what the listing names your Popcorn Assistant, after you approve the plan for the call. The marketplace page has an "Add to Claude" button for adding the plugin.